**Q: Beginner here. How do I turn a normal C# method into something MCP clients can call on my server?**

Make it a tool, which takes two attributes and one registration call in the MCP C# SDK (`ModelContextProtocol.AspNetCore` 2.4.0 on .NET 10). Mark the class with `[McpServerToolType]`, mark each method with `[McpServerTool, Description("...")]`, and pass the class to `WithTools`:

```csharp
using System.ComponentModel;
using ModelContextProtocol.Server;

var builder = WebApplication.CreateBuilder(args);

builder.Services.AddMcpServer()
    .WithHttpTransport()
    .WithTools<MathTools>();

// build the app, map the MCP endpoint, and run it here

[McpServerToolType]
public sealed class MathTools
{
    [McpServerTool, Description("Add two numbers together.")]
    public static double Add(double a, double b) => a + b;
}
```

`AddMcpServer()` adds the server, `WithHttpTransport()` selects HTTP, and `WithTools<MathTools>()` registers `Add` along with its description.